The Medidata connector in Claude links Claude to a customer's data on the Medidata platform. Medidata provides clinical trial solutions to the life sciences industry, and the connector is built for its customers. It is a remote connector, so the integration depends on Claude's ability to use remote connectors. Once connected, a Medidata customer can use Claude for two broad goals: streamlining support for the Medidata platform and optimizing the selection of sites for clinical trials.